Two unwanted additions can be headed off in the prompt for a legal summary: details supplied where the document is silent, and an introduction placed ahead of the content. If a sublease says nothing explicit about parking, for example, the summary should mark that gap. Anthropic's Python example for Claude Opus 5.6 covers both concerns in a single line of its user message, which reads `If any information is not explicitly stated in the document, note it as "Not specified". Do not preamble.`